**The ⋯ menu on a Claude Tag private suggestion**

The **⋯** menu on a private suggestion, a card from Claude Tag that only one person in the Slack channel can see, holds the **Mute for a week** option. The menu is absent when the suggestion is in a channel that has no Configure page. Such a channel can still be muted indirectly: a mute you set from a suggestion in another channel covers it as well.